**Q: If I run /client-comms-log with no flag it just adds an entry, right? And do I need the case ID?**

Yes on both counts. In the legal-clinic plugin from Anthropic's anthropics/claude-for-legal repository, the /client-comms-log skill lists its arguments this way:

```
[case-id] [--add (default) | --read | --summary | --patterns]
```

With no flag given, the mode is `--add`, which logs a new client communication. The other three flags show recent entries (`--read`), give a one-paragraph condensed read (`--summary`) or scan the log for concerns (`--patterns`). A case ID is required, since each log belongs to a single case. If you leave it out, the skill tells Claude to prompt you for it.